**Stubbing Managed Agents calls in tests: which header holds the key**

A test stub that checks incoming requests for an API key should look in two places when it stands in for Claude Managed Agents (beta) endpoints, because the real endpoints take the key in two ways. A stub that reads only `x-api-key` would miss the key from certain clients. SDK releases that identify the API version as `anthropic-version: 2026-10-21` put the key in the other accepted form, `Authorization: Bearer <key>`.